**Connecting to your own computer over SSH**

Wen, a mobile developer on a company laptop, tries pointing Claude Desktop at `localhost` as if it were a remote server. The app answers with "SSH to this device isn't available".

Claude Desktop shows this error when two conditions hold together. First, the host of the SSH remote session resolves to the device itself. That covers `localhost`, `127.0.0.1`, and a tunnel or port forward that ends on the device. Second, the `allowedWorkspaceFolders` setting restricts workspace folders.

Routing through a tunnel back to the same laptop therefore hits the same error. Wen has two options. She can connect to a different host. She can also use a local session, unless the `disableDesktopLocalSessions` setting turns local sessions off.